Passing the `anthropic-beta` header gives access to beta features on Claude Platform on AWS just as on the Claude API, but not every beta is reachable. Three are currently missing from the platform. One of them requires the developer to create the app in a first-party Claude API organization, and that one is signing in with Claude. The remaining two unavailable betas are workload authorization grants and linked billing.